**Q: So the configuration-driven hook example in plugin-dev always enforces its size limit once it's installed?**

No. The example Claude Code hook script in the plugin-dev hook-development reference enforces nothing unless strict mode is on. It takes `strict_mode` from the `strictMode` key and `max_file_size` from the `maxFileSize` key of its JSON configuration file, then does this:

```bash
# Skip if not in strict mode
if [ "$strict_mode" != "true" ]; then
  exit 0
fi

# Apply configured limits
input=$(cat)
file_size=$(echo "$input" | jq -r '.tool_input.content | length')
```

Any value other than `"true"` skips all checks with `exit 0`, and the default is `false`. In strict mode, the script reads the hook input, measures the length of `.tool_input.content`, and compares the result to the configured maximum with `[ "$file_size" -gt "$max_file_size" ]`.